An estimator at a machine shop opens an extracted request for quote and sees a tolerance on a bore. She wants to know whether it was printed on the drawing or came from somewhere else, before she prices the part.

The intake form contract in the claude-for-manufacturing plugin answers this on every spec. The form is emitted by the `customer-inquiry-intake` skill and consumed by `quote-build`, and each `specs` entry carries a `reading_basis` saying how its value got onto the form. It takes one of four values:

- `printed_callout`: printed against the feature on the drawing.
- `general_note`: the drawing's general tolerance note, applied to this feature.
- `from_text`: stated in the RFQ text or a written spec, not on a drawing.
- `unreadable_flagged`: present but not legible.

If her bore shows `printed_callout`, the tolerance was printed against that feature.